**True or false: five claims about Enterprise Admin API key scopes**

Each statement concerns a scope, meaning a permission selected for an Enterprise Admin API key. Decide before reading the answer.

**1. "An organization owner can select `read:academy` for a key."**
False. The only scopes open to an organization owner are the four Compliance API ones, and only on a key for their own organization: `read:compliance_activities`, `read:compliance_user_data`, `read:compliance_org_data`, and `delete:compliance_user_data`. All four depend on the Compliance API being on.

**2. "Once a chat is deleted, everything it produced is gone."**
False. With `delete:compliance_user_data`, removing a chat also removes its other artifacts, but its code artifacts survive. The scope can delete code artifacts, such as Claude Docs documents, along with files, projects, and project documents.

**3. "A Compliance API scope can call Plugins API endpoints."**
True. While the Compliance API is on, `read:compliance_org_data` can call every Plugins API `GET` endpoint and every `GET` endpoint of the beta Connectors API. It does this in addition to reading effective settings, security posture, and organization metadata (names, types, roles, and groups).

**4. "A member's personal plugin is out of reach of `write:plugins`."**
False. Deletion under that Plugins API scope extends to personal plugins. The scope also uploads plugins and versions, picks the version that members are served, and alters installation settings. Reading plugins and their settings, and downloading their files, sit under `read:plugins`.

**5. "Claude Academy enrollment data includes email addresses."**
True. A key holding `read:academy` reads enrollments through the Admin API, and members' email addresses come with them.